**My key shows Connected in the Claude Console, so I assumed setup was finished. Is there anything left?**

One step remains. On Claude Platform, a customer-managed encryption key (CMEK), such as a Google Cloud KMS key, has to be attached to a workspace after it's verified. On the Claude Console's Data retention page:

1. Pick the workspace in the dropdown menu at the top.
2. Choose the key under **Encryption key** and click **Save**.
3. Tick the checkbox stating that you have read the CMEK documentation, and click **Confirm**.

The Console responds with **Workspace settings updated.** Double-check both the workspace and the key before confirming, because an attached key can't be removed or replaced. A new workspace is the better choice, since existing data stays under Anthropic's key.